**How can I tell from the Claude Console whether a workspace is actually on EFS? Ours shows the Anthropic managed card.**

That card answers it: the workspace isn't on Enterprise Frontier Safeguards (EFS). Workspaces on the **Anthropic managed** card use Anthropic-managed storage, which is storage that Anthropic runs, and Anthropic stores encrypted copies of their prompts and responses. The card is the default for the Claude models that require 30-day data retention.

EFS, currently in beta, is Zero Data Retention for eligible organizations. It requires customer-owned storage, where Sealed Safety Data (encrypted prompts, responses, and model reasoning) is written to a bucket in your own cloud account rather than to storage that Anthropic runs.